**Questions and answers: Claude Code work that runs away from your prompt**

*I need to close out this terminal task, but Claude isn't finished. What do I run?*

Use `/background`, or `/bg` for short. Claude Code detaches the current session so that it runs as a background agent, and the terminal is freed. To leave a last instruction, put it after the command:

```
/background finish the remaining tests
```

*How do I check on it afterwards?*

Monitor the detached session with `claude agents`.

*Can I send a copy to the background and keep working in this session?*

That is the job of `/fork`, which copies the conversation into a new background session while the current one keeps running. `/background` moves the session itself.

*Does `/batch` work in a folder that isn't a git repository?*

It can. `/batch <instruction>` is a bundled skill that carries out a large codebase change in parallel, with each background subagent working in an isolated worktree. Those worktrees have to come from somewhere, so the skill requires either a git repository or a `WorktreeCreate` hook that creates them. Outside a git repository, Claude Code v2.1.281 or later is also required.

*Is there a command that looks for high-value work to take on?*

`/big-bets [area or idea]` starts a cloud session to find the work that could make or save you the most money. The area or idea is optional:

```
/big-bets checkout flow
```

*Why doesn't `/big-bets` show up for me?*

It requires Claude Code v2.1.354 or later, and it is rolling out gradually. Check whether your `/` menu lists it, since meeting the version requirement does not guarantee that it appears.